A clinical professor keeps seeing first-meeting notes from her students that skip the questions she cares about, and some students accept matters the clinic should have sent elsewhere. She wants her own first-interview standards built into the tools the students use.

The `/legal-clinic:build-guide` skill, part of the legal-clinic plugin in Anthropic's anthropics/claude-for-legal repository, handles this in its intake step. The skill tells Claude to show the supervising attorney the generic intake defaults for the practice area, which are the same defaults the `client-intake` skill uses, so she edits a starting list. Claude then captures five things: questions to add, questions to remove, questions to rephrase, a list of red flags, and good-fit criteria, meaning what makes a case one the clinic takes versus one it refers out. Student-facing skills read the resulting guide before producing output.